**My guess is that people use Claude.ai completely differently on weekends. Did Anthropic's AI Fluency Index bear that out?**

Only to a small degree. In the sample of Claude.ai conversations from January 20–26, 2026, Saturday rates were slightly lower for some of the fluency behaviors that Anthropic tracked. Iteration and refinement, which means following up on and improving an initial response, appeared in 81.4% of conversations on Saturday, against a weekday peak of 87.9%. Anthropic reads this as suggesting modest differences between casual and purposeful use. The overall pattern did not change, though: no day of the week showed meaningful structural deviation, and most behaviors varied by just 1–5 percentage points day to day.